**Claude Code and small faults at Capitec**

Claude Code, the coding agent that engineers at the South African bank Capitec use, has helped the bank trace very small faults. Anthropic's customer story on Capitec says that faults the engineering team would once have left alone now get investigated. Its example concerns a day when one message out of a billion was delayed by three seconds. Claude Code mapped the environment and found the cause of that delay.